Tomás, a cloud engineer, has staff signing in to Claude Desktop with their company accounts and wants the requests to reach models on Amazon Bedrock. His first plan is to send the sign-in token straight to AWS.

That plan fails, because Amazon Bedrock itself does not accept the identity provider's token. Claude Desktop on 3P supports the combination through a proxy. Tomás keeps `inferenceIdpOidc`, the object (available since version 2.7032.0) that defines the organization's OpenID Connect identity provider and is used when `inferenceCredentialKind` is `external-idp`. He then makes two more settings:

1. He sets `inferenceBedrockBaseUrl` to a proxy that checks the token.
2. He lists his models in `inferenceModels`.

The user's token arrives at the proxy as the Bearer credential. The proxy must check the token's audience (`aud`); if it skips that, it accepts any token from his tenant.